# Worked example: three failed Read calls in Claude Code

A developer asks Claude Code to look at a rendered site map. Three calls to the Read tool, which loads files for Claude, fail for different reasons.

**First call: a bad path.** The `file_path` argument contains a null byte.

```text
Read file_path cannot contain null bytes (\0). Remove the null byte and try again.
```

The developer does nothing. This text is the tool's result, it tells Claude what to correct, and the turn keeps going. Write, Edit, NotebookEdit, Glob and Grep apply the same check to their path or pattern arguments. Had the developer been on a version before v2.1.281, the turn would have ended here: a null byte in a Read, Write, Edit or NotebookEdit path produced an error naming `Path contains null bytes`, and the tool never ran.

**Second call: a pipe.** The developer points Claude at a pipe that streams the renderer's output. Read quits after more than 128 MB has arrived.

```text
Cannot read this as an image: <path> is a pipe or a device, not a regular file, and it sent more than 128MB without ending.
```

The remedy is to give Claude a regular image file.

**Third call: an oversized file.** The saved render is 200 MB, above the 128 MB ceiling for image files, so none of it is read.

```text
File is too large to read as an image (the limit is 128MB): <path>. If it is an image, resize it or export a smaller copy, then read that.
```

If Claude resizes the image or reads a smaller copy, no action is needed. If Claude stops, the developer exports a lower-resolution copy under 128 MB and supplies that path.